After a two-day hackathon, a developer at a toy company scripts the removal of the throwaway conversations in Claude Enterprise. The chats disappear, but several documents that participants produced in Claude Docs are still around.

This is how deletion through the Compliance API behaves. The Enterprise Admin API key scope `delete:compliance_user_data` deletes chats, files, projects, project documents, and code artifacts, a category that includes Claude Docs documents. Deleting a chat takes its other artifacts with it but leaves its code artifacts in place. The script has to delete those code artifacts themselves, which the same scope allows.

To look up what is left, the key also needs `read:compliance_user_data`, because the delete scope does not cover read endpoints. Both scopes work only while the Compliance API is on.